# Troubleshooting: the Claude Models API says `supported: true`, but the request fails

The Models API returns a `capabilities` object for each Claude model. A `supported` value of `true` describes what the model accepts, and other parts of the request or your organization's settings can still make the call fail. Find the matching case below.

**Thinking turned off.** The request sends `thinking: {type: "disabled"}` and `thinking.types.disabled.supported` is `true`. Look at the effort level, since the model may not permit that level while thinking is off. Note also that models without thinking support report `true` for this flag, whereas `false` marks a model that refuses `"disabled"` with a 400 error.

**Up-front thinking turned off.** The request sends `thinking: {type: "between_tools"}` and `thinking.types.between_tools.supported` is `true`. Effort is again a possible cause, because the model may disallow the chosen level in combination with `"between_tools"`. A `false` flag would have meant a 400 error from the model's rejection of the setting itself.

**Web search or code execution.** The `server_tools` capability shows the tool as supported. Organization settings can block the request anyway. An administrator can disable web search, for example, so ask whether that has happened.

**Async tools.** This feature lets you answer a slow tool call right away and deliver its result later. With `async_tools.supported` at `true`, rejection remains possible when the particular call can't be async, or when the organization has HIPAA readiness enabled.

These causes are examples, and the API can reject such requests for other reasons too.